To dodge the expense of re-caching, a developer of a board-meeting prep assistant trims the conversation before resending a declined request to a second model. Answers suffer, because the earlier context is gone. The assistant uses the Claude API with `claude-opus-5-6`.

Fallback credit targets this cost directly. Prompt caches belong to a single model, so a retry writes the conversation to the fallback model's cache. With the credit, the part that was already cached is billed at the cache read price instead. That price differs by model.

How she gets the credit depends on how she retries. Server-side fallback and client-side fallback apply it for her. Since she wrote this retry herself, she has to redeem it by sending the token from the refusal along with the retry.